# Decision Guide: Running a Study Session with the Law-Student Plugin

This guide covers the `session` skill of the law-student plugin in Anthropic's claude-for-legal repository.

**Do you want a set number of questions and a plan that adapts?** That is the case the skill is designed for. Requests such as "let's do 5 cards on [subject]", "run me 10 questions on [subject]" or "do a session on [subject]" are its trigger phrases.

**Do you want to write essays?** Use the `--essay` flag. The skill loads `bar-prep-questions`, gives you as many essay prompts as you asked for, and grades them with the essay-mode rubric.

**Would cards suit you better?** Use `--flashcards`. The plugin's `flashcards` skill is loaded and your chosen number of cards is run in `--drill` mode.

**Does `study-plan.yaml` exist?** If it does, your results are appended to its `session_history` at the end of the session, in the schema that the `study-plan` skill sets out. Without that file, they are written to:

```
~/.claude/plugins/config/claude-for-legal/law-student/session-history.yaml
```

**How many earlier sessions do you have on this subject?** With 2 or more prior sessions in the history, the closing report adds the pattern versus those sessions. With fewer, that item is left out. The remaining four items do not depend on prior sessions:

- your score as X/N, with the percentage
- the questions you missed, tagged by subtopic
- the subtopics that were weak in this session
- what the study plan now recommends next